**Shortest possible Python for tagging a request with a linked customer's profile while the cost stays with us?**

Pass `user_profile_id` to the regular Messages call in the Anthropic Python SDK and skip both the beta header and `billing_policy`:

```python
import anthropic

client = anthropic.Anthropic()

message = client.messages.create(
    model="claude-opus-5-6",
    max_tokens=1024,
    messages=[{"role": "user", "content": "Hello, Claude"}],
    user_profile_id="uprof_01HV9Z",
)

for block in message.content:
    if block.type == "text":
        print(block.text)
```

Run it as your operator service account. The request counts in the usage of profile `uprof_01HV9Z`, and your organization pays because no `billing_policy` says otherwise. This is the simplest operator-paid call in Linked billing (Claude Platform OAuth, beta). It fails for an organization that Anthropic has limited to billing customers, which gets `linked_billing_required` back from the Claude API.